Lucía coordinates training at a logistics company and has made several decks in Claude over a month. She asks two things: is there a way to look up the ones she made, and how does a finished one come out as a file?

She made them with Brightdeck, the Claude marketplace plugin for PowerPoint-compatible presentations, and its list of tools, the named actions it offers in Claude, has four that apply:

```
deck_list_presentations
deck_get_presentation
deck_export_pptx_url
deck_export_pdf_url
```

The first two are retrieval tools: `deck_list_presentations` is named for listing presentations and `deck_get_presentation` for getting one. The other two are export tools, one for each format that Brightdeck exports: `deck_export_pptx_url` for PowerPoint (.pptx) and `deck_export_pdf_url` for PDF. Lucía's first question falls to the retrieval pair and her second to the export pair.